Four main use cases describe how an investment firm's engineering, data, and security staff put Claude to work: working with Claude across the software lifecycle, modernizing legacy systems, building systems that serve agents as well as people, and running Claude Code under controls set by the firm. Anthropic lists these in the back-office chapter of its guide "The AI investment firm."